**Terminal on the agent's desktop: OK or not?**

Leave it off unless the task calls for it, and do the same with run dialogs and launchers. Under the beta computer toolset in Anthropic's Python and TypeScript SDKs, once one of these holds keyboard focus, the `type`, `key`, and `hold_key` tools run whatever Claude types. A click can also launch a program. When the task does require one, take two precautions. Have a person approve keyboard input and clicks, which you do in the `confirm` approval callable passed to your desktop driver. Then isolate the desktop so that a command's reach ends at what the task needs.